An IT support shop has cleared every requirement for a county help-desk contract, and the owner can staff it. He still wonders whether bidding is a good use of his time, since another vendor has held the work for years.

In the grant-rfp-writer skill of Anthropic's Small Business plugin, the go/no-go reference calls this last check fit and odds, reached only if eligibility, mandatory qualifications, compliance mechanics and capacity all passed. It weighs five things:

- Incumbent: a recompete against a satisfied incumbent is usually a no.
- Scope alignment: how much is core work versus a stretch.
- Competition: set-aside pools are smaller, while open competitions can draw hundreds.
- Cost to bid: hours to prepare, honestly counted.
- Award size against effort: a USD 40k grant with a 60-page application and quarterly reporting may not be worth it.

His first step is learning whether the county is happy with its current vendor.